**KeyError on `sensitivity_labels["reason"]` in my Inference hooks handler. Isn't it always there?**

Only two of the four types carry it. `unreadable` means the file can hold a Microsoft Purview sensitivity label but something in the file kept Anthropic from reading one. `not_checked` means Anthropic didn't read the labels or the read didn't finish. Both add `reason`, which is `null` when no other reason fits.

The remaining types have no `reason` field. `found` adds a `labels` list, and `not_applicable` means Anthropic doesn't read labels from that kind of file, such as an image or a text file. Branch on `type` before touching `reason`. This object is part of the file frame, sent by file checks (beta) in Inference hooks for Claude Enterprise organizations.